# Decision record: approving tool calls from two places

**Status:** accepted (illustrative record)

**Background.** A Python worker drives a Claude Managed Agents session with the reference custom tool loop, the asynchronous loop for production clients. Some custom tool calls arrive with `evaluated_permission` equal to `ask` and wait for a `user.tool_confirmation` event that allows or denies them. The worker prompts in a terminal, and the team also wants a web dashboard that can answer.

**How the loop behaves.** For each call, the loop takes the first processed `user.tool_confirmation` as the decision and does not care who sent it. Three things follow:

- The dashboard, as another client, can approve. When its allow lands first, a terminal prompt that is still open ends.
- An approval sent by an earlier run of the worker counts after a restart.
- A script can approve its own call if it can use an API key, a Claude API access token or a self-hosted worker's cloud credentials. A processed confirmation therefore does not show that a human agreed.

**Options.**

1. Keep all three kinds of credential out of the script's reach. This is the first defense.
2. If that cannot be done, record the user's answer before sending it, and run an `ask` call only if that record allows it.

**Decision.** We take option 1, because we control what scripts can access, and we leave the loop's first-confirmation rule unchanged.

**Revisit when.** If a deployment ever leaves one of those credentials within a script's reach, option 2 applies. The worker then checks our own record of the user's answer before running any `ask` call, whatever confirmation appears among the session's events.